"Which parts would the software do, and which parts stay with my people?" A chief financial officer at a logistics company asks this before she approves any AI trial for her accounting staff.

Anthropic gives its view in the on-demand webinar "How finance teams use Claude Cowork". There, Anthropic places Claude Cowork in a finance workflow as the handler of first-pass narrative and supporting schedules, meaning the initial written draft and the schedules that back up the numbers. The stated purpose is that the team's time "goes to the judgment calls that actually need a human". On Anthropic's account, the division for the CFO's staff is that Cowork takes on the first-pass writing and the supporting schedules, while her accountants and analysts spend their hours on the decisions that require human judgment.